One post per weekday, carrying the title "Daily brief, <weekday> <month> <day>", is what Anthropic's daily-brief quickstart asks its scheduled agent to produce. The post goes to one named Slack channel, which in the template is the placeholder `C0345678912` (#example-brief), and the agent is told to keep that channel out of the material it reads. These instructions make up the Destination section of `preferences.example.md` in `managed-agents/daily-brief`.